Whether an application talks to Anthropic directly or goes through an AWS, Google Cloud, or Microsoft offering, there is a route to having Claude filter tool results in code before they reach the context window. The direct route is the Claude API. The other three are Claude Platform on AWS, Claude Models on Google Cloud (Anthropic managed), and Microsoft Foundry (hosted on Anthropic). These four are where the Messages API offers programmatic tool calling, on select models.